**I estimated our Claude API spend from the size of one request, and the monthly bill is nowhere near it. What did I miss?**

Most likely multi-turn history growth. When an estimated baseline cost diverges from a known monthly bill, the usual cause is conversation history that grows across turns, which a single-turn estimate doesn't capture. Comparing against the bill is the right habit: sanity-check any estimated baseline this way whenever a bill figure is available. To get a better number, roll up your application's logged `usage` objects per task instead of per request, and price regular input, cache writes, cache reads and output each at its own rate from Anthropic's current Pricing page. If the baseline still comes from reading code, label it an estimate.